"Does the store-nothing arrangement I keep hearing about apply to this too?" asks a curious intern working on a font-pairing tool, where an agent renders sample posters over long multi-step jobs.

The arrangement is zero data retention (ZDR), and the agent runs on Claude Managed Agents, which is in beta on the Claude API and Claude Platform on AWS. The ZDR status of Managed Agents is "Not eligible". One exception exists: self-hosted Managed Agents under Legacy ZDR. Self-hosted here means that workers on the developer's own infrastructure claim the sessions and run their tool calls.

The general answer for the poster agent is therefore no. Managed Agents sessions are stateful resources whose transcripts persist until someone deletes them. Unless the team both self-hosts and is under Legacy ZDR, the intern should describe the agent as outside ZDR.